# Briefing: Planning a Project on the Zoom REST API

This briefing summarizes what the `build-zoom-rest-api-app` skill, in the partner-built Zoom plugin of anthropics/knowledge-work-plugins, tells a team that is scoping a Zoom integration.

**Coverage.** The skill's feature list spans meeting management, webinar operations, cloud recordings, and reports and analytics. User provisioning covers creating, updating, deactivating and deleting users. Team Chat, Zoom Phone and Zoom Rooms are on the list too, as is AI Companion, which produces meeting summaries, transcripts and AI-generated content.

**Events, queries and transcription.** Webhooks deliver real-time notifications for 100+ event types. WebSockets stream events over a persistent connection and need no public endpoints. A GraphQL interface, still in beta, serves flexible queries from one endpoint, `v3/graphql`. For file and archive transcription there is AI Services / Scribe, whose Build-platform endpoints are JWT-authenticated.

**What must be in place first.** Four items are required:

1. A Zoom account. The Free tier includes API access, but its rate limits are lower.
2. An app registered on the Zoom App Marketplace.
3. OAuth credentials, either Server-to-Server OAuth or User OAuth.
4. The appropriate scopes for the endpoints that the project will call.

**A limit to plan around.** Each user may perform 100 meeting or webinar create/update operations per day, with the allowance resetting at 00:00 UTC. For bulk operations, the skill recommends distributing the work across different host users.